The Neon connector is linked to Claude through OAuth. During the authorization step, the user picks one of two access levels: read-only or full access. The connector's listing in the Claude marketplace adds a warning about how it should be used: "Always review and authorize actions before execution." That advice comes at the end of the listing's description of the connector.